**Admin API keys that read Usage and cost reports**

An Admin API key that reads **Usage and cost reports** in Claude for Government can be created by the roles set in release 2026.11.12.1. That release changed the rule so that any Owner or Primary Owner of the organization could create one. A tenant administrator could also do so when acting as an Owner in that organization.